**Why the tool name alone is not the dispatch key for Claude's computer and browser tools**

A dispatcher that maps tool names to handlers needs a second key once computer use or browser use is involved. These features of the Claude API are toolsets made up of member tools, and Claude calls a member by putting its name, such as `navigate` or `screenshot`, in the `name` field of a `tool_use` block. The toolset the member belongs to travels in an additional field whose value is `"computer"` or `"browser"`. That field is `toolset_name`, and routing should use it alongside `name`.